`stream.detachVideo(userId, specificElement)` is the two-argument form of the detach method in the Zoom Video SDK for Web. Passing an element as the second argument detaches the user's video from that one element. In the video-rendering guide of the Zoom plugin for Claude, the element is located with `document.querySelector` and a selector of the form `#video-${userId} video-player`, which targets the `video-player` element inside the user's video container.

```javascript
const specificElement = document.querySelector(`#video-${userId} video-player`);
await stream.detachVideo(userId, specificElement);
```